# Scoring notes: safety stops and session limits in Anthropic's agent benchmarks

Some benchmark attempts never produce an ordinary answer from the model under test. Anthropic's cost measurements record several such cases, and their treatment varies.

**Counted as failures.** In the output-cap benchmark (about 130 internal repository tasks, plain Claude API agent loop), a safety refusal failed the task. Claude Opus 5.5 lost two attempts this way in each run capped at 16,384 output tokens, plus one each at 64,000 and 128,000. Claude Fable 5.2 was refusal-free at 16,384 and 64,000. Its 128,000-token run contained one refusal and one attempt halted by a safety monitor in the evaluation environment. Both count against the 78.2% score, which would be 78.8% without the halted attempt.

**Scored zero.** On Chartography, a chart-reading benchmark run on Claude Managed Agents, six Claude Fable 5.1 attempts from August 24, 2026 reached the 15-minute session cap and received 0.

**Answered by another model.** In those same August runs, Claude Opus 5 answered two charts per run after a safety refusal. Substitution also touched a pairing in which a low-effort Claude Opus 5 executor consulted Fable 5.1 through the Managed Agents advisor, a second model that the executor asks for guidance. A production safety filter stopped the advisor's own reply 4 times out of 219, and Opus 5 replied instead. That pairing consulted on 88% of tasks per run, scored 63.0 and 67.0, and cost $0.47 USD a chart.

**Later settings.** The Claude Opus 5.5 Chartography runs of September 20, 2026 had server-side fallback off and a safety classifier on every tool call. Fable 5.1 at its default, `high`, ran under matching settings on October 7, 2026 and averaged 80.0 (82, 79, 79).